**Q: A colleague told me that if we skip the SharedArrayBuffer setup in our embedded Zoom app, we lose things like virtual backgrounds and gallery view. Is he right?**

He is, according to the Web SDK Embedding guide in the partner-built Zoom plugin for Claude, found in Anthropic's knowledge-work-plugins repository. That guide, which covers embedding the Zoom Meeting SDK and Video SDK on the web, says SharedArrayBuffer is required for three features:

- 720p sending
- Virtual backgrounds
- Gallery view

Your colleague named two of them; sending video at 720p is the third. For cross-origin embedding with SharedArrayBuffer, the guide also requires the server to send `Cross-Origin-Opener-Policy: same-origin` and `Cross-Origin-Embedder-Policy: require-corp`, so plan on those headers if you want any of the three features in that setup.